**I've written a few tool definitions for Claude. Is there an Anthropic example showing how to test whether an agent can actually use them?**

Yes. The Claude Cookbook has a Python notebook called "Tool evaluation", published on September 10, 2025. It loads evaluation tasks from an evaluation file, and agents run those tasks independently using the tool definitions you supply. Each task pairs a prompt with an expected answer, so you can check whether the agent got the right result with your tools. The notebook uses the Anthropic Python SDK with the model `claude-sonnet-4-6`:

```python
from anthropic import Anthropic

client = Anthropic()
model = "claude-sonnet-4-6"
```

Besides the answer, each run gives you the agent's summary of its steps, its feedback on the tools, and timing for the tool calls.